Migration from Claude Sonnet 5 to Claude Sonnet 5.5 treats prompts and effort differently. Prompts should carry over and perform well as written. The effort setting, which is the main control over how much the model thinks, should be chosen again. Claude Sonnet 5.5 has recalibrated levels, so a given level produces a different amount of thinking than the level of the same name on Claude Sonnet 5. Run a fresh sweep of the levels against your own evals to pick one.